Teams that call the Messages API on Amazon Bedrock, as distinct from Amazon Bedrock (bedrock-runtime), have eleven models that think between tool calls with Available status. They are Claude Haiku 5.5; Claude Sonnet 5 and 5.5; Claude Opus 4.7, 4.8, 5 and 5.5; Claude Mythos 5 and 5.1; and Claude Fable 5 and 5.1. One further model, Claude Haiku 4.5, gets the behavior in beta with deprecated extended thinking. This behavior is interleaved thinking.